**The `citations` list on text blocks in a Claude API response**

The `citations` list appears on a text block in Claude's response when that block uses a search result, meaning a retrieved document the app sent as a `search_result` block with citations enabled. The API returns the answer split into text blocks, and each one that uses a search result has this list. One block looks like this in Python:

```python
{
    "type": "text",
    "text": "You can start a return from the Orders page.",
    "citations": [
        {
            "type": "search_result_location",
            "source": "help.example.com/returns",
            "title": "How to return an item",
            "cited_text": "Start a return from the Orders page. Returns are free.",
            # ...plus a few fields that locate the quote
        }
    ],
}
```